CodeRabbit, the code review platform powered by Claude, is available to buy through the Claude Marketplace. An organization that has an existing Anthropic commitment can apply that commitment to the purchase. The listing carries a "Request to buy" option and invites organizations to contact the team to find the right path for them.